**Q: I'm new to edtech and curious about something. Schools already have apps for writing student comments, so what gap did Dolly think was left for a Claude-based product?**

The gap Dolly identified was in the quality of student records and feedback. Owen Morgan, Dolly's co-founder and CTO, said in Anthropic's case study: "We discovered that teachers lack the time and proper tools to maintain quality records of student performance." He said most teachers rely on basic applications that pull generic comments from pre-written libraries, "providing no real context or personalization." The case study notes that without meaningful student data, teachers miss opportunities to intervene and support struggling learners. Dolly's platform uses Claude in Amazon Bedrock to create detailed student progress reports.